Before an operations lead at a retail chain approves a project, she wants to know which outside capabilities her team's agent can use on Azure and how they will tell whether each one is working. Five tool integrations available for Claude in Microsoft Foundry hosted on Azure are tool search, the MCP connector, web search, web fetch, and structured outputs. The webinar "Claude in Microsoft Foundry: Tool Integrations in Practice" explains how each of these works on that platform and how to confirm that a setup is correct. It also goes through the setup checks that get all five tools running correctly the first time. Her team can watch it on demand, then apply those checks to their own deployment before she signs off.